Containment requires knowing where a quantity is located, and one on-hand figure per part cannot say that. For this reason the consolidated dataset contract in the claude-for-manufacturing plugin does not accept a total on the `parts` tab as a record of stock. On-hand quantity must be broken out with a separate row for each combination of part and location, and those rows belong on the `inventory` tab.